A handler that checks Claude API responses for the tag `code_execution_20260521` will never see a sandbox call labeled that way, even if the request declared exactly that version of the code execution tool. Response blocks always label a code execution caller `code_execution_20260120`, whichever of the two versions was declared, so that is the string to compare against. The place to read it is the `tool_use` block, whose `caller` field records which caller invoked the tool.